Five hundred lines is the length to stay below when writing the instructions for a custom Claude skill. An author whose draft is approaching that number should take out the detailed reference material and place it in separate files, such as a document in the skill's `references/` folder. The 500-line guideline applies to the skill's main file, `SKILL.md`, the one required file in every skill folder.